The `multiagent` block of an agent's definition configures multiagent orchestration in Claude Managed Agents (beta), and it is more limited on Amazon Bedrock. On that platform the block accepts only the `coordinator` type. The `multiagent_20261001` type is not available on Amazon Bedrock, and neither are advisor models, which are models that a session's primary thread consults for guidance. This configuration therefore cannot be used there:

```json
{
  "multiagent": { "type": "multiagent_20261001" }
}
```